**Document types supported by citations**

The Claude API's citations feature accepts three document types, and the type of document being cited determines the format of the citation that comes back:

- A plain text document yields citations in the char location format.
- A PDF document yields citations in the page location format.
- A custom content document yields citations in the content block location format.

Code that reads citations should therefore expect the format that matches the kind of document Claude cited from.